Claude Managed Agents includes the ability to define outcomes, in which a session is given a target result and a quality measure and the agent iterates toward them. The product's status is beta, and its beta header is `managed-agents-2026-04-01`. Three platforms offer it, each in beta: the Claude API, Claude Platform on AWS, and Claude Models on Google Cloud (Anthropic managed).